An Android user who wants a drafted email, a calendar event or a timer to land in the right app doesn't have to copy text out of a chat and paste it elsewhere. Messages, emails, events, alarms, timers and location lookups can all be started from the conversation itself, because Claude on Android connects with the device's system apps. Every Claude plan includes this connection, although the location tool is currently unavailable to Team and Enterprise members and health features are a beta limited to Pro, Max and Ultra.